`EnvironmentWorker.run` and `EnvironmentWorker.handle_item` are names from the self-hosted sandboxes feature of Claude Managed Agents. The same feature involves `environments.work.poller(drain)` and `beta_agent_toolset`. On the command line, Anthropic's `ant` CLI has two related commands under `beta:worker`:

```
ant beta:worker poll
ant beta:worker run
```

Webhook-driven wake is also part of self-hosted sandboxes in Claude Managed Agents.